# Design note: adding Claude sign-in to a project-tracking app

**Goal.** Our web app will let people sign in with Claude through Claude Platform OAuth, using Anthropic's Claude sign-in button.

**Placement.** The button belongs beside an application's other sign-in options. Our login and registration screens each show a group of such options, and the Claude button joins that group on both screens.

**Wording.** Any of six phrases is allowed, which lets us fit the label to the screen. Registration will use "Sign up with Claude". Login will use "Log in with Claude", matching the verb on our existing buttons. The four phrases that we are not using now remain available: "Sign in with Claude", "Continue with Claude", "Link your Claude account" and "Link your Claude identity". A proposed label, "Connect to Claude", was dropped because it is not among the six.

**Service status.** Anthropic classes Claude Platform OAuth as a Beta Service. It is prerelease software, provided under the Service Specific Terms along with our agreement with Anthropic; the Commercial Terms of Service are an example of such an agreement.

**Risk.** Until the beta ends, Anthropic can alter endpoints, parameters and behavior, and the service might not be fit for production use. We will try the button in our staging environment first and keep our current sign-in options in place. The OAuth code will live in one back-end module so that a changed endpoint or parameter means a small edit.